**We're thinking of moving from regex to BM25 tool search. I figure BM25 indexes different parts of the tool definition, so do we need to move our keywords around?**

The two variants of the Claude API's tool search tool look at identical fields. Both `tool_search_tool_regex_20251119` and `tool_search_tool_bm25_20251119` search four things:

- tool names
- tool descriptions
- argument names
- argument descriptions

Any text that is searchable under one variant remains searchable under the other. What changes is how the search is phrased. On Claude 4.5 and later models, which support both variants, the regex one has Claude write a case-insensitive Python `re.search()` pattern of up to 200 characters, and the BM25 one has it write a natural language query of up to 500 characters.